Before writing any code, an engineering lead at a logistics firm sketches how Claude should process a many-step vendor review. She sees several ways to split the work and wants one question that sorts them.

The Claude Agent SDK gives her three ways to run a multi-step task: a single agent, subagents, and a dynamic workflow. The question that separates them is who holds the plan. With a single agent, Claude works step by step and keeps the plan in its context. With subagents, a lead agent holds the plan and spawns workers. With a dynamic workflow, the plan is a JavaScript script that Claude writes and the Claude Code runtime executes.

If she picks the third option from Python, she needs `claude-agent-sdk` 0.2.90 or later, which bundles Claude Code v2.1.154 or later. She should also expect higher token use, since a workflow spawns many subagents.